Advising, fundraising and operations were the areas that a university data and AI team set out to support when it began building custom applications on Claude's models, linked to the institution's own data. That work ran alongside a campus-wide licensing move in October 2025, when all students, faculty and staff received Claude and the university concentrated on training, governance and classroom integration. Anthropic's Claude Enterprise case study attributes this digital transformation to Syracuse University, a private New York research university enrolling over 20,000 students.